Mei's script compresses her work notes whenever a Claude Code session closes. In a terminal it takes about four seconds and succeeds. Launched automatically on exit, it leaves half-written archives behind.

The script is running out of time. It is registered as a `SessionEnd` hook, a handler Claude Code runs when a session ends, and these hooks have a default timeout of 1.5 seconds. That limit applies in three situations: when Mei exits, when she runs `/clear`, and when she switches sessions with interactive `/resume`. A four-second job doesn't fit in any of them.

She can shorten the work or give it more time. One way is to set `timeout` in that hook's configuration. The other is the environment variable `CLAUDE_CODE_SESSIONEND_HOOKS_TIMEOUT_MS`, which takes milliseconds.